**Before I copy Anthropic's sample approval callback for the browser toolset, what does it ask and what does it wave through?**

The sample for the beta toolset prompts on two members and approves all others. Condensed, the Python logic is:

```python
GATED = {"javascript_exec", "file_upload"}

def confirm(context):
    name = context.member
    if name not in GATED:
        return True
    ...  # where: escaped page URL; detail: escaped input
    question = f"Allow {name} on {where}?\n{detail}"
    ...  # passed to ask_user(question)
```

You write `ask_user()` yourself (`askUser()` in the TypeScript SDK version).

Since the gate looks only at the member name, it has a blind spot. A `navigate` to a `javascript:` URL runs script in the page, yet this callback would return `True` for it. Your driver must refuse such URLs, and in the sample the URL policy does so before `confirm` runs.